`morning-plant-pulse`, from Anthropic's Claude for Manufacturing plugin, replies with a summary of about 150 words, 200 at most, plus one line per day record showing its key, `data_complete`, any gap, and whether it was stored. The full page lives on the dashboard or in a file. When the publish returns no URL, the page is saved to this path, which the reply names:

```
pulse-output/operations-<site>-<YYYY-MM-DD>.html
```

The full page is printed in the reply only if nothing was published and no file can be written. A request that picks or skips sections gets those sections in the reply in full.